**Q: Can I change the model or permission mode of a Claude Agent SDK session while it's running? In Python I can't find any such method on what `query()` gives me.**

Yes, provided the session was started with streaming input, meaning it takes successive messages while it stays open. Both languages have the same two setters: `setModel()` / `set_model()` switches the model, and `setPermissionMode()` / `set_permission_mode()` switches the permission mode, which governs what the agent can do without approval.

Where you call them depends on the language. In TypeScript, they are methods on the object that `query()` returns. Python's `query()` returns a plain iterator without control methods, which is why your search came up empty. In Python, use `ClaudeSDKClient` and call the setters on the client.